Nobody at Hana's architecture firm has asked for a certain directory connector yet, but she already knows the firm uses a different tool and wants to head off requests for it in Claude.

A Connector Request Block does that. The Claude API's beta Organization reference manages it on a single path:

```
POST   /v1/organizations/connector_request_blocks/{directory_connector_id}
DELETE /v1/organizations/connector_request_blocks/{directory_connector_id}
```

`POST` blocks that one directory connector for the organization, and it works whether or not any member ever asked for the connector, so Hana does not need to wait for a request to arrive. If the firm changes tools next year, `DELETE` on the same path removes the block, and members are able to ask for the connector again.